Implicit knowledge, trade-offs and design decisions are hard to infer from code alone. To get around that, a team can hand Claude Opus its architecture docs, wikis, entry points, git history and past vulnerabilities, as it would a security engineer on the first day. The draft threat model that follows should set out system context, assets, entry points and trust boundaries, group earlier bugs into relevant vulnerability classes, and record which vulnerabilities matter, which don't and the reasons. Anthropic's guide "Using LLMs to secure source code" (May 2026) calls this the bootstrap step.